# Five Claude Code commands, before and after version 2.1.285

Version 2.1.285 of Claude Code changed how several commands behave. The table compares the earlier behavior with the behavior that the release introduced.

| Command | Before 2.1.285 | As changed in 2.1.285 |
|---|---|---|
| `/tasks` | Did not fold Claude Code's own background work into one row | Folds that work under one "System tasks" row, and Enter on the row shows the tasks |
| `/claude-api` | Could be run from Remote Control clients | Can no longer be run from them |
| `/config chrome=true` | Enabled Claude in Chrome by default | Directs you to the /config panel |
| `claude mcp get` | Did not hide the launch details of stdio MCP servers provided by plugins | Hides their command, arguments and environment values |
| `/ultrareview` with a partial clone (macOS and Linux) | Fell back or refused when git's version looked too old | Sends a working-tree snapshot on git 2.31 or newer |

Some behavior stayed in place. `/config chrome=false` still turns Claude in Chrome off when it was on, and `claude mcp get` still prints the variable names for those plugin servers even though it hides the values.

The `/ultrareview` row needs two additions. A partial clone is a clone made with git's `--filter` option, and on older git versions one that is missing some of its working tree's files is refused instead of fetched. A clone made without `--filter` uploads.